With Resumable Messages (beta on the Claude API, header `resumption-2026-10-08`), a model that takes over a refused turn has a limited view of the refused output's text. It sees a piece of that text only if a tool result comes after it. Suppose the refusing model wrote a paragraph, a tool result followed, and then it wrote a second paragraph before refusing. The model taking over sees the first paragraph and doesn't see the second.